**Q: Planning question. Does Claude Platform on AWS keep its own calendar for retiring models, or can I track just one?**

Track one. Claude Platform on AWS, which Anthropic operates and you access through your AWS account, follows the lifecycle schedule of the first-party Claude API. The deprecation and retirement dates that Anthropic publishes for a model on the Claude API are the dates to plan around on Claude Platform on AWS too.

Launches line up in a similar way, with a slightly softer promise: a new model typically appears on Claude Platform on AWS on the same day that it reaches the first-party Claude API. "Typically" is not a guarantee for every release, so confirm that a model is available before you schedule a rollout around it.